**How can my code detect that an encryption key problem, and not a passing outage, is blocking Compliance API transcript reads?**

Not from the message of a single response. For organizations with customer-managed encryption keys, `GET /v1/compliance/apps/sessions/local/{session_id}/messages` returns a 503 reading "Captured content is temporarily unavailable. Try again shortly." on every page holding content that the key cannot decrypt. That happens when the key was disabled, revoked or destroyed, or when it cannot be reached, and it lasts as long as the key is unusable.

The wording matches the transient case exactly, and an unusable key never shows up as `not_captured`. Recurrence is the only signal, so track these failures per organization. When the error keeps repeating for one organization that uses such a key, suspect the key.